"A demand letter sent without thinking about those is worse than no letter." The items meant are leverage, BATNA (the best alternative if no agreement is reached), tolerance for downside, privilege filters and who will really read the letter. A careless letter skips these questions, and pre-writing, where the value is said to lie, forces them. This is the stated purpose of the demand-intake skill in Anthropic's claude-for-legal litigation-legal plugin.